**Why a session response alone cannot produce a trace link**

After `client.beta.sessions.create()` returns in the TypeScript SDK, the code holds `session.id` but nothing that identifies a workspace, since Claude Managed Agents leaves that field out of the response. The Console's live trace page still needs one, and no workspace-agnostic path exists as a shortcut. A team whose API key belongs to a non-default workspace therefore copies the workspace's ID from the Console URL bar and keeps it in config beside the key.

```ts
// workspaceId comes from your config, stored alongside the API key
const url = `https://platform.claude.com/workspaces/${workspaceId}/agents/sessions/${session.id}`;
```